A developer at a small logistics company copied an older Python snippet that capped Claude's reasoning at a fixed number of tokens. She changed the model name to `claude-sonnet-5-5`, ran it, and the call failed before any answer came back.

```python
import anthropic

client = anthropic.Anthropic()
client.messages.create(
    model="claude-sonnet-5-5",
    max_tokens=4000,
    thinking={"type": "enabled", "budget_tokens": 1024},
    messages=[{"role": "user", "content": "Explain quantum computing."}],
)
```

The feature she is reaching for is extended thinking, in which Claude reasons in thinking blocks before its final answer. Her snippet uses the legacy manual-budget form, and Claude Sonnet 5.5 does not accept it: the Messages API returns a 400 error of type `invalid_request_error`. Claude Sonnet 5.5 takes `thinking={"type": "adaptive"}`, where the model decides how much to think for each request. She steers the depth with `output_config={"effort": ...}` in place of a token count.